# Questions and answers: where traces go and which workspaces they cover

These questions concern the `anthropic_beta_telemetry_destinations` data source in the Anthropic Terraform provider, which is public beta software. A telemetry destination is a registered OTLP/HTTP endpoint that the API delivers traces to.

**Why do two attributes share the name `endpoint_url`?**
The top-level `items.endpoint_url` is the base URL of the destination's endpoint. The nested `items.traces.endpoint_url` is a complete URL for traces, shown exactly as registered, and it is `null` for a destination that has none.

**Which address does the API post traces to?**
It uses `traces.endpoint_url` when that attribute is set. Otherwise it takes the destination's base `endpoint_url` and adds `/v1/traces`. As an illustration, a base URL of `https://collector.example.com` with a `null` trace URL leads to `https://collector.example.com/v1/traces`.

**What else does `items.traces` report?**
Besides the String `endpoint_url`, it holds the String `content_mode`, the Boolean `enabled` and the Number `max_content_bytes`. Together these four read-only attributes are the destination's settings for the traces it receives.

**How is workspace coverage expressed?**
`items.workspaces` states which workspaces in the organization the destination covers. It has three read-only nested attributes, named `all`, `exclude` and `include`.

**Can the results be narrowed to certain workspaces?**
The optional `workspace_ids` argument returns only destinations that cover at least one of the listed workspaces, up to 100 IDs of the form `wrkspc_...`. An empty list matches nothing.

```hcl
data "anthropic_beta_telemetry_destinations" "scoped" {
  workspace_ids = ["wrkspc_..."]
}
```